A mobile developer tries to refresh her existing Claude Code installation with `npm install -g @anthropic-ai/claude-code@latest`, and npm stops with `npm error code ENOTEMPTY`. The error means that npm failed while moving the old package directory aside.

The output tells her what to remove. The `npm error path` line names the directory npm couldn't move. She deletes that directory, along with any `.claude-code-*` directories next to it, which earlier interrupted runs can leave behind. Then she reinstalls and checks the result:

```bash
npm install -g @anthropic-ai/claude-code@latest
claude --version
```

A working install prints a version such as `2.1.211 (Claude Code)`. On npm 12, which skips Claude Code's postinstall step by default, she reinstalls with the npm 12 fix instead: either the native installer, or adding the package to `allow-scripts` in her user npm config before reinstalling.